# Choosing a Skill in EULER for Partner Managers

The Claude marketplace plugin EULER for Partner Managers includes four skills: `pending-approvals-triage`, `portfolio-pulse`, `partner-briefing` and `generate-qbr`. The right one depends on the question that a partner manager is trying to answer.

**Is a meeting with one partner coming up?** Choose `partner-briefing`. It prepares a briefing on that partner ahead of the meeting. The plugin's listing calls it a "30-second read" that covers what the partner will want to discuss, what the manager should raise, and key stats from the last 30 days.

**Is it time for a quarterly review of one partner?** That is the job of `generate-qbr`, which writes a Quarterly Business Review (QBR) document with EULER MCP tools, the tools that the plugin's skills orchestrate. It is meant to be used whenever the user mentions a QBR, a quarterly review or a partner business review.

**Does the question concern all partners at once?** Turn to `portfolio-pulse`. Working through EULER MCP tools, it fits a customer's entire partner portfolio on one screen: totals, top performers, who needs attention, and coverage gaps.

**What is waiting on a sign-off?** For this, `pending-approvals-triage` uses EULER MCP tools to list everything that awaits a customer admin's approval. Partner applications, pending referrals and pending deal registrations appear in a worklist that is prioritized and sorted by age.